**"Your daily briefs are paused" message in Slack**

"Your daily briefs are paused. Connect your Claude account to keep them going." A Slack member sees this text from Claude when they have no connected Claude account and have reached one of the per-member limits on direct messages billed to their organization, whether for time, spend, or sessions. The message refers to the scheduled morning brief and end-of-day wrap set up through Claude Tag's daily brief offer.